Halfway through the morning, Adaeze realizes that the instructions she gave Claude for a form-validation fix left out one field. She leads a team at a ticketing startup and wonders whether she must wait for the job to finish before correcting it.

In Claude Code on the web, the browser-based feature that Anthropic introduced on October 20, 2025 and now calls cloud sessions, she can step in during the work. Each session comes with real-time progress tracking, so she can follow what Claude is doing as it happens. She can also actively steer Claude to adjust course while it is working through tasks, which is how she would bring in the missing field.

Each session runs in its own isolated environment as well, so the form-validation session is separate from any other session she has started.